"Prompting recap" is the first lesson of Anthropic's "Real world prompting" course, and it is where Anthropic recommends that learners begin. The course, found in the GitHub repository anthropics/courses, has five lessons, and each one builds on key concepts taught in the lessons before it. That dependence is the reason Anthropic gives for starting from the beginning.